**Getting an artifact setting changed on a Team or Enterprise plan**

A Claude user who wants artifacts switched on for their organization, or a template made available, needs someone with the right role to make the change. On a Team plan, that person is an Owner or the Primary Owner. For an Enterprise organization, it can be either of those, or someone whose custom role includes the appropriate admin permissions. The custom role option for editing organization settings applies to Enterprise plans.